A legal operations analyst is preparing a slide for her general counsel and needs a number for how an Anthropic model handled real legal work, along with who measured it. Harvey measured it during early access to Claude Opus 4.6, before the public launch. On BigLaw Bench, Harvey's own benchmark for real-world legal work, Claude Opus 4.6 scored 90.2%. Anthropic's February 9, 2026 article reported that this made it the first Anthropic model to break 90% on that benchmark, and that 40% of tasks received perfect scores. The figure comes from Harvey's testing on Harvey's benchmark, so her slide should credit it that way.